**Q: Embedding Zoom in React Native: what order do things happen in?**

The `zoom-meeting-sdk-react-native` skill, part of the partner-built Zoom plugin in anthropics/knowledge-work-plugins, gives the lifecycle as five stages:

```
init -> auth -> join/start -> in-meeting -> cleanup
```

Initialization comes first and authentication follows it. The third stage is either joining a meeting or starting one as the host. After that the app is in the meeting, and cleanup is the last stage. The `@zoom/meetingsdk-react-native` wrapper has methods whose names match several of these stages: `initSDK(config)`, `joinMeeting(config)`, `startMeeting(config)` and `cleanup()`. The skill links to a Lifecycle Workflow document, `concepts/lifecycle-workflow.md`, and places it first among its quick links.